**Q: What does Claude Duet do when a draft gets stopped for containing private details? And how dependable is that screening?**

When the automated check for sensitive information blocks a message, Claude Duet can decide to rewrite it without that information and share the new version with you for approval. This applies to either reason for a block: information it must never share, or information that needs your consent. As for dependability, Anthropic says these safeguards will occasionally miss something or flag a harmless message. That is why they work alongside the approval mechanisms, which are designed to keep you in control of what gets sent. Anthropic expects to keep iterating on the classifier as it learns more about how people use Claude Duet.